**Q: I run vendor risk reviews. With AI agents in the picture, what should we be asking suppliers?**

Anthropic's "Zero Trust for AI Agents" guide recommends two questions for an organization's third-party risk management process. Ask suppliers how they are preparing for accelerated exploit timelines, and ask whether they are scanning their own code.

The recommendation follows the guide's advice on open-source dependencies, where it says to evaluate the security health of every dependency that agent infrastructure loads. The guide tells organizations to apply the same expectations to their vendors.